An engineer at a travel booking startup keeps a typed model for every API reply her service handles. She has just added a step that removes a Claude Managed Agents session, and she needs to define the shape of what comes back so her code can record that the removal happened.

The beta Delete Session endpoint of the Claude API, `DELETE /v1/sessions/{session_id}`, returns a `BetaManagedAgentsDeletedSession` object. This object is the confirmation that the session has been permanently deleted, and it has three fields:

- `type`, which is always `"session_deleted"`
- `session_id`, a string with the ID of the deleted session
- `id`, a string that is deprecated in favor of `session_id`

She models `type` as a fixed literal, stores `session_id` in her log, and builds nothing on `id` because of its deprecated status.